**Q: AI systems keep getting more capable. Doesn't human review become unnecessary once you're using a really advanced one?**

The AI Fluency framework takes the opposite position. As taught in Claude Academy's AI Fluency Framework Foundations course, it holds that even the most advanced AI systems benefit from human judgment and oversight. It supplies three skills for exercising that judgment: Product Discernment (evaluating the quality of outputs), Process Discernment (assessing how the AI approached the task) and Performance Discernment (evaluating how the AI behaved during the interaction). Used together, the three help ensure that your collaboration with an AI remains guided by thoughtful human judgment.